**Is the `status` in the tunnel proxy's log Anthropic's answer? I've been reading it that way while testing our Claude Enterprise MCP tunnel on Docker Compose.**

It comes from your side. On a `request completed` line in the log of `mcp-proxy`, the tunnel stack's proxy, `status` holds the response that your organization's own MCP server returned.

For a test tool call made through the tunnel's connector in claude.ai, read it this way:

- `200` or `202` at the time of the request means that the tunnel works.
- `401` before the member signs in is normal.
- Any other status for the call, or no line at all, means that you need to find where the request failed.

Make sure that you're reading the right line: its `request_host` must be the connector's hostname.